Claude Enterprise's Analytics dashboard lives in claude.ai, at claude.ai/analytics. An administrator opens it to see how people use Claude in a Claude Enterprise organization, the kind meant for Claude apps such as claude.ai. A Claude Console organization, which builds with the Claude API, has Usage and Cost pages in the Claude Console instead.